Three weeks instead of an estimated three months: that was the time needed to rebuild the internal data repository on which analysts at IDC Research (IDC) rely for research, as Anthropic reported on October 28, 2026. Anthropic's article also noted a significant drop in bugs in shipped code after Claude Code came into use for testing. Both results belong to IDC's engineers, the company's first team to take up Claude.